**Q: I expected the ERP rule skill for Tres Finance to show system classifications like STAKING REWARDS in their own list, apart from my custom tags. Isn't that how it should look?**

A: No. The tres-erp-rule-suggestions skill, in the TRES Finance plugin for Claude Code, tells Claude to merge system-assigned classification activities and user-assigned custom activity labels into one section headed "TAGS". Its wording is firm: "Never present classification activities separately — they ARE tags." The two kinds are fetched with separate queries, one grouping by `tx.classification.activity` and the other by `tx.customActivityLabel.labelValue`, but the rule engine's `tags` filters treat them as equivalent. In `transaction_profile.txt` they therefore share a single list:

```
TAGS (N unique):
  TAG_NAME: X txs
```